`end_turn`, `tool_use` and `schema_enforcement_failed` are stop reasons that each call for different handling when Claude Opus 5.6 is used with structured outputs or strict tool use. At `end_turn`, the JSON output can be used. At `tool_use`, the tool calls can run. At `schema_enforcement_failed`, the response gets discarded and the request is retried a limited number of times. Code should make this check before it does anything else with the response.